**Can adding an Agent Skill actually make a working agent worse? Ours is stable and I'm nervous about touching it.**

Yes, in three ways. The Skill can trigger incorrectly, it can conflict with Skills you already run, or it can supply poor instructions. Any of these can degrade the agent's performance, which is why evaluation should be a requirement before every production deployment.

Run the evaluation twice over: once in isolation, with the Skill alone, and once alongside your existing Skills, which is called coexistence testing. Before approving, verify triggering accuracy (it activates for the right queries and stays inactive for unrelated ones), output quality, and the absence of regressions across the whole active Skill set. That last check is the one that addresses your concern about a stable agent.